**Q: My Zoom Windows project won't compile, and the errors point into Zoom's own headers. Is there anything in the Zoom plugin for Claude about this?**

Yes. The Zoom plugin, a partner-built plugin in the GitHub repository anthropics/knowledge-work-plugins, has a Windows Meeting SDK troubleshooting guide titled "Common Build Errors and Solutions". It lives at `partner-built/zoom-plugin/skills/meeting-sdk/windows/troubleshooting/build-errors.md`.

The guide opens by saying that the Zoom Windows SDK has several header dependency bugs that cause compilation errors. It then works through the most common failures, giving symptoms, a root cause and a solution for each. These include `uint32_t` being undefined, `AudioType` being undefined, `YUVRawDataI420` being an incomplete type, and a listener class that can't be instantiated because it is still abstract.